The `reason` values for an enforcement action (a restriction or ban on a Claude Platform user profile) are `unsupported_region`, `fraud_or_abuse`, `high_harm`, `usage_policy_violation`, `account_compromise`, and `unspecified`. Each action in `enforcement_actions` carries one of them to say why Anthropic opened it. Don't treat these six as final: Anthropic can add values to the enforcement fields, and your code has to handle any it doesn't recognize.